Anthropic's client SDKs work with Claude in Microsoft Foundry through a platform-specific package or client class. They are one of several ways to send requests: direct HTTP calls, for example with cURL, and the `ant` CLI are also options. Microsoft Foundry serves the Claude models with Azure-native endpoints and authentication, and it makes features such as the 1M-token context window available.